Saving a plugin's files and making its skills usable by members are separate steps in the Claude Plugins API, and the first can succeed while registration with claude.ai stays incomplete. A repeat upload of those files restarts registration, at a price: one more identical version, normally served immediately, whose content scan can take the plugin away from members. Pinned plugins, whose served version was chosen through `served_version_id`, never report this state on upload. For unpinned ones it appears as `503` with `registration_pending`.